A `TeammateIdle` hook in Claude Code runs when an agent team teammate is about to go idle, and it receives two fields beyond the common input fields. `teammate_name` gives the name of that teammate. `team_name` is a team name derived from the session, and it is deprecated, with removal planned for a future release.

```json
{
  "session_id": "abc123",
  "transcript_path": "/Users/.../.claude/projects/.../00893aaf-19fa-41d2-8238-13269b9b3ca0.jsonl",
  "cwd": "/Users/...",
  "permission_mode": "default",
  "hook_event_name": "TeammateIdle",
  "teammate_name": "researcher",
  "team_name": "session-a1b2c3d4"
}
```